**My plan was to ignore confirmation requests I don't like and let them expire into a rejection. That works on Bedrock, right?**

No. In Claude Managed Agents on Amazon Bedrock (beta), a tool call that waits for approval never expires. The session waits with no time limit, and only two actions from your client end the wait: responding to the confirmation request or interrupting the session. An ignored request leaves the session paused.

Leaving it paused has a cost when the session's tools run on Amazon Bedrock AgentCore Runtime, which gives each session its own container. A long wait can outlast that container and the files in it, so work the agent stored there can be gone by the time you respond.